**Manual review for litigation discovery is eating our budget. How do I tell whether this is a job for an LLM like Claude?**

What you describe is one of the key indicators. Needing to review a high volume of documents efficiently and affordably is a sign that Claude fits a legal summarization task. Large-scale review is time-consuming and expensive when people do it by hand. Claude can process and summarize vast amounts of legal documents rapidly, which significantly reduces both the time and the cost of review. Litigation discovery is one of the tasks where this is particularly valuable, along with due diligence and contract analysis, because efficiency is crucial in all three.